**How to Export a List From `ant` as YAML, JSON Lines or Plain Text**

Three consumers might want the same list of agents: a YAML parser, a line-oriented shell tool, and a loop that needs bare strings. The `ant` CLI serves each with a different flag combination. The examples use `beta:agents`, a beta resource. List endpoints auto-paginate, so none of these commands needs a paging loop.

**1. For a YAML parser.**

```bash
ant beta:agents list --transform "{id,name,model}" --format yaml > agents.yaml
```

`--format yaml` gathers a list's items, or a stream's events, into a single YAML list that a parser can read. The `--transform` value is a GJSON path, which filters or reshapes the response before it prints. On a list endpoint it is evaluated once per item, not against the surrounding envelope. The exception is `--format raw`, where it addresses the envelope.

**2. For `grep` and `head`.**

```bash
ant beta:agents list --transform "{id,name,model}" --format jsonl | grep Coding
```

With `jsonl`, every item occupies exactly one line of JSON, so a matching line is a complete item. This is the format for parsing list output in a script.

**3. For plain strings.**

```bash
ant beta:agents list --transform name --format yaml --raw-output
```

`--raw-output`, abbreviated `-r`, prints string results with no surrounding quotes, much as `jq -r` does. Combined with `--format yaml`, it changes the layout: the strings that `--transform` selects appear as plain lines in place of a YAML list. Leave `--raw-output` off when a YAML parser expects a list.